The invite email for a shared Claude chat goes to each person the sharer adds on claude.ai. It contains the sharer's name, the title of the chat and a link to open it. That link is tied to the email address the sharer entered and works for no other. If the recipient forwards the email, the link won't open for whoever receives it. To get another person in, the recipient has to ask the sharer to add them.